An online retailer's engineer wants an agent to rewrite 3,000 product listings, with a separate worker for each listing, all in one job. The job ends early with an error. It runs on Claude Managed Agents (beta), where dynamic workflows let the agent start a workflow run: a job for work with many pieces, carried out by threads, each an isolated context with its own history.

A run is limited to 1,000 threads over its whole life. When a run goes over the server's limit, it ends with `result.error.type: "thread_limit_error"`, and that value identifies this failure. One thread per listing asks for three times the limit, so the engineer should plan for fewer threads in a run. The number of a run's threads might still pass 1,000, so code that counts them should not treat 1,000 as a hard ceiling or flag a higher count as impossible.